# Worked example: daily tokens per model with the Python SDK

Suppose you want to know how many tokens each model consumed on each day of the first week of September. The Usage and Cost Analytics API (beta) answers this through its usage endpoint, `GET /v1/organizations/analytics/usage`, which reports token and request counts. A question about dollars would go to `GET /v1/organizations/analytics/cost`, which reports cost in USD.

Set `ANTHROPIC_API_KEY` to your key, then run:

```python
import anthropic

client = anthropic.Anthropic()

rows = client.beta.organization.analytics.usage.list(
    starting_at="2026-09-01T00:00:00Z",
    ending_at="2026-09-08T00:00:00Z",
    time_bucket_width="1d",
    group_by=["model"],
    limit=10,
)

for row in rows:
    print(f"{row.starting_at} {row.group.model}: {row.usage.total_tokens}")
```

Grouping by model with daily buckets yields one row for every model and day that has usage. The row with the largest `total_tokens` comes first. The argument `limit=10` is a page size only: the SDK retrieves later pages as the loop reads on, so the loop can print more than ten lines.

Underneath, the JSON response has four top-level fields: `data`, `has_more`, `next_page`, and `data_refreshed_at`. Every row in `data` holds `starting_at`, `ending_at`, `group`, and `usage`. One `usage` object looks like this:

```json
{
  "uncached_input_tokens": 1284500,
  "cache_creation": {
    "ephemeral_1h_input_tokens": 0,
    "ephemeral_5m_input_tokens": 215300
  },
  "cache_read_input_tokens": 3200000,
  "output_tokens": 891000,
  "total_tokens": 5590800,
  "server_tool_use": {
    "web_search_requests": 12
  },
  "requests": 4210
}
```

The loop reads only `total_tokens`, but the same object separates uncached input, cache creation, cache reads, and output, and it counts web search requests and total requests.